Claude Desktop's Code tab shows the "Remote managed settings failed to load" warning as a line in the conversation when the user sends a message, and adds a new line when the state of the fetch changes. Three related messages about server-managed settings appear the same way:

* `Remote managed settings are still loading`: the session went ahead while the fetch was running.
* `Remote managed settings did not load`: the fetch ended without an answer.
* `Remote managed settings have now loaded`: the settings loaded after one of these warnings, and the rest of the line says whether a remote policy applies.